Inbox-manager, a skill in Anthropic's Small Business plugin, tells real inquiries from sales pitches by what the message describes. An inquiry describes the sender's own problem and asks whether the owner can help. A pitch describes the sender's product, and pitches are handled without ever being surfaced to the owner. For a genuinely ambiguous message, the skill says to treat it as an inquiry, reasoning that one wasted qualification costs far less than one missed customer.